# Comparing `setup`, `mcp-proxy` and `tunnel-client` in a Claude Enterprise MCP tunnel

The reference Docker Compose file for an MCP tunnel runs three services from two images.

| | `setup` | `mcp-proxy` | `tunnel-client` |
| --- | --- | --- | --- |
| Image | `PROXY_IMAGE` | `PROXY_IMAGE` | `TUNNEL_CLIENT_IMAGE` |
| Entrypoint override | `/setup` | None | None |
| Profile | `setup` | None | None |
| Mounts | All of `./data` | Single files | Single files |
| `restart` | Not set | `unless-stopped` | `unless-stopped` |
| `stop_grace_period` | Not set | 35s | 70s |

`setup` is the setup component. It can create a certificate authority (CA) and a server certificate, and add the CA through the tunnel certificate API, which is in beta. Its command takes two values from `.env`:

```yaml
    command:
      - init
      - --api-url=https://api.anthropic.com
      - --output=dir:/data
      - --transport=relay
      - --tunnel-id=${TUNNEL_ID:?}
      - --tunnel-domain=${TUNNEL_DOMAIN:?}
      - --skip-token
      - --register-ca
```

The other two services never mount the whole directory. Each of their mounts has this shape, shown for the client's connect token:

```yaml
      - {type: bind, source: ./data/connect-token, target: /etc/tunnel-client/connect-token, read_only: true, bind: {create_host_path: false}}
```

The client's second mount places `./config/tunnel-client.yaml` at the path in `connect --config=/etc/tunnel-client/config.yaml`.

Each grace period outlasts a timeout in that service's config: `shutdown_timeout` (30s in the reference config) for the proxy, and `drain_timeout` (60s) for the client. The client declares `depends_on` with `mcp-proxy: {condition: service_started, restart: true}`, so Compose stops it ahead of the proxy and restarts it with the proxy.